**True, false or "can't tell": how do I code the third outcome?**

*I'm writing an ownership check for recovering failed uploads to Claude Platform's Plugins API. Our key is shared, and sometimes the candidate version has `release_notes` set to `null`.*

Map "can't tell" to false. If `release_notes` is `null`, or anything else stops you from confirming ownership, treat the plugin or version as not your upload. What follows depends on the endpoint. After Create a version, having no newer version of yours means you send the upload again, accepting that two identical versions may result. After Create a plugin, you don't go on with the plugin named in the `409 plugin_name_taken` response and instead follow the general guidance for that error. A unique `release_notes` value on each build helps you avoid this outcome.